`managedProjects`, the Claude Desktop on 3P key for ready-made projects, holds entries with four string attributes. `id` is required, unique in the list, and made of lowercase letters, digits and hyphens; a new ID makes a new project. `name` is required and appears in the user's list of projects. The optional `description` is a short text that users see with the project, and the optional `instructions` are for Claude in that project.

```json
{
  "id": "release-notes",
  "name": "Release notes",
  "description": "Draft notes for each release.",
  "instructions": "Group changes by feature area."
}
```